"Same model, three different worlds: Japan, India, Australia", a Builder stage session at Code with Claude, listed four participants. They were Jason Bigman of Anthropic, Rye Smith of Spruik Co., Sumeet Doshi of HaemoLink and Yuta Hayashi of Determinant, Inc. Hayashi also appeared earlier on the same agenda, as the speaker for "How to integrate Claude into your daily life", a Builder stage talk presented in Japanese and scheduled from 11:30 to 12:00.